Priya, the Primary Owner of her publishing house's Claude Enterprise plan, wants plugin updates to flow in from GitHub without her clicking anything. When she tries to switch this on, the page says: "Cannot access repository. Ensure the repository exists and the Claude GitHub App is installed." The App is installed, and her manual updates work.

The likely cause is her own GitHub access. For a GitHub-synced plugin marketplace, which Team and Enterprise organizations use to distribute plugins from a repository, whoever turns automatic sync on or off needs admin-level access to that repository on GitHub. Claude checks this through the person's personal GitHub connection, which is separate from the Claude GitHub App installation. Without admin access, that message appears even when the installation is correct. Priya needs admin-level access to the repository before she can change the setting.